**How little a skill needs**

Hannah, a QA tester, has put off saving her bug-report template for Claude Code because the list of possible settings looks long and she expects to fill in each one before anything works.

In a Claude Code skill, a `SKILL.md` file of instructions, all frontmatter fields are optional. Frontmatter is the YAML block between `---` markers at the top of the file. Only `description` is recommended, so that Claude knows when to use the skill. One field is enough for her:

```yaml
---
description: Format for writing bug reports
---

Include steps to reproduce, the expected result and the actual result.
```

Without `name`, the command name defaults to the skill's directory name. If she left out `description` too, Claude Code would use the first non-empty line of the Markdown content in its place.